On his second week at a logistics firm, Tomás is asked to make a Python script print shipment details while Claude is still writing them into a tool call. The script already loops over the streamed response, but he can't tell which items in the loop carry those details.

With tool use and streaming in the Claude API, tool arguments come as InputJsonEvent events, and Python code recognizes them by the chunk type `"input_json"`:

```python
for chunk in stream:
    if chunk.type == "input_json":
        print(chunk.partial_json)
        current_args = chunk.snapshot
```

In this loop, `stream` is the streamed response and `chunk` is one event from it. The `if` line skips other events, such as regular text. `chunk.partial_json` is one piece of the JSON arguments, which the script prints. `chunk.snapshot` is the cumulative JSON from all chunks received so far, stored here in `current_args`.